Reviewing retention settings and sending a test request is how a company verifies its setup on the Claude API, Claude Platform on AWS, and Claude Models on Google Cloud (Anthropic managed). A company on Microsoft Foundry, Amazon Bedrock, or Claude Models on Google Cloud (Google managed) gets confirmation from its Anthropic account team instead. Both paths establish that zero data retention (ZDR) access is on, which must be known before eligible customers' traffic moves.